# Incident review: an advisor swap that broke open conversations on Claude Fable 5.2

**Setup.** A team runs a data-pipeline agent on the Claude API with the advisor tool, a beta feature in which the model handling the request (the executor) receives advice from a second model (the advisor). Both roles were filled by Claude Fable 5.1.

**First deploy.** The executor moved to `claude-fable-5-2` while the advisor stayed on Claude Fable 5.1, and requests came back with a 400 `invalid_request_error`. An advisor can't be less capable than its executor, which leaves a Claude Fable 5.2 or Claude Mythos 5.2 executor with two valid advisors: Claude Fable 5.2 and Claude Mythos 5.2. Claude Mythos 5.1 would have been refused as well.

**Second deploy.** The team pointed the advisor definition's `model` at `claude-fable-5-2` everywhere at once. New conversations worked. Conversations that sent back thinking blocks from before the swap got a 400 error, because the advisor's `model` is part of `tools`, and the prefix check rejects a request when anything ahead of a thinking block has been altered.

**What should have happened.** The executor and the advisor's `model` (`claude-fable-5-2` or `claude-mythos-5-2`) belong in a single change, applied to new conversations. For sessions that had to continue, this setting, sent with the `thinking-binding-controls-2026-08-01` beta header, drops the affected blocks and avoids the error:

```json
{
  "thinking": {
    "type": "adaptive",
    "block_binding": {"prefix_mismatch_behavior": "drop_block"}
  }
}
```

It is a stopgap, since dropping blocks can raise output tokens.

**A smaller option.** The executor could have stayed where it was, with only the advisor upgraded, because every executor model accepts `claude-fable-5-2` as its advisor. Advice from a Claude Fable 5.2 advisor arrives encrypted, so any logging code that reads the advice text needs review first.